**I'd rather be walked through things slowly than dig around on my own. My understanding is that AI School by MakeBox has a mentor meant for that kind of session. True?**

True. The last entry in the plugin's Claude marketplace listing is a second `school-mentor`, described as a "Patient AI-school mentor for AI School by MakeBox". It is intended for a learner who wants a guided session. The examples given are choosing a path, studying a lesson step by step, starting a project, and preparing a question for the human teacher. It shares its name with another `school-mentor` entry in the same plugin, which is described as onboarding a learner and guiding them along their personal learning path.